**Q: Which cache-breaking changes in a Claude conversation heal on the next request, and which keep costing me?**

Anthropic checked the follow-up request on October 20, 2026, using the Messages API, the 5-minute prompt cache, adaptive thinking, and a 101,000-token conversation on Claude Fable 5.1, Claude Opus 5.5, Claude Sonnet 5.5, and Claude Haiku 5.5. After a top-level effort change, a mid-conversation system message, or 25 tokens added to the end of the system prompt, the next request read the new cached prefix. A new status line at the front of the system prompt wrote the whole prompt again. System prompt edits were accepted in that test, but on these models they can get a 400 error when an earlier thinking block is sent back.